**Q: I'm new to selling and honestly have no idea if I'm charging too much. Can Claude show me what other Etsy sellers ask for something similar?**

The Competitor Shop Tracker for Etsy plugin in the Claude marketplace has a skill, meaning a named task, for this question. It is called `compare-prices`. As the plugin's listing describes it, the skill compares the seller's price with the prices of top Etsy listings for the same kind of product. It is meant for when a seller asks what others charge, or whether their own price is too high or too low. Note the benchmark: your price is set against top listings for your kind of product.